**I need to send a header and a body field that the Anthropic Java SDK has no method for. Must I drop down to a raw HTTP client?**

No, the params builders handle undocumented parameters directly. The builder of a params class such as `MessageCreateParams` has one method for each part of the request: `putAdditionalHeader()`, `putAdditionalQueryParam()`, and `putAdditionalBodyProperty()`.

```java
import com.anthropic.core.JsonValue;
import com.anthropic.models.messages.MessageCreateParams;
import com.anthropic.models.messages.Model;

MessageCreateParams params = MessageCreateParams.builder()
    .maxTokens(1024L)
    .addUserMessage("Hello, Claude")
    .model(Model.CLAUDE_OPUS_5_6)
    .putAdditionalHeader("Secret-Header", "42")
    .putAdditionalQueryParam("secret_query_param", "42")
    .putAdditionalBodyProperty("secretProperty", JsonValue.from("42"))
    .build();
```

Watch the value types in this pattern. The header and query parameter are plain strings, and the body property is wrapped in `com.anthropic.core.JsonValue`, the SDK's type for JSON values. Pass only trusted input to these methods, since they can replace values that the client sets.